**I've got a workspace ID, a user ID and an API key in my shell. What's the curl command to remove that member?**

With the values in `WORKSPACE_ID`, `USER_ID` and `ANTHROPIC_API_KEY`, this command calls the Claude API's Delete Workspace Member endpoint:

```bash
curl https://api.anthropic.com/v1/organizations/workspaces/$WORKSPACE_ID/members/$USER_ID \
    -X DELETE \
    -H 'anthropic-version: 2026-10-21' \
    -H "Authorization: Bearer $ANTHROPIC_API_KEY"
```

The `-X DELETE` flag sets the HTTP method, and both IDs go into the URL path. Your API key travels in the `Authorization` header as a Bearer token. The `anthropic-version` header is optional for this endpoint. On success you receive HTTP 200 and a JSON object with `type` set to `"workspace_member_deleted"`, plus `user_id` and `workspace_id`.